Tomás wants to test the Model Context Protocol (MCP) servers listed in his team's shared `mcp.json` without changing the file. His habit has been to copy it to a temporary folder first.

The MCP Inspector's TUI client (its terminal interface) has two ways of opening a server file, and one of them makes the copy unnecessary:

```bash
mcp-inspector --tui --catalog mcp.json   # writable catalog, seeded empty if missing
mcp-inspector --tui --config mcp.json    # read-only session, errors if absent
```

`--config` suits Tomás, because the session is read-only. It fails with an error if the file does not exist, so a mistyped path is reported. `--catalog` treats the file as writable and seeds an empty catalog when the file is missing.

If he passes neither flag and names no ad-hoc server on the command line, the TUI uses the default writable catalog, `~/.mcp-inspector/mcp.json`.